**Q: I'm new to review agents. How would I know whether mine is finding the right things?**

Give it a repository whose bugs you already know. The Claude Cookbook's scheduled repository reviewer (Claude Agent SDK, Python) uses planted bugs and known changes as an answer key. A correct first run reports both planted bugs: `app/config.py` copies the whole environment into the config and prints it, and `divide` in `app/math_utils.py` has no zero guard.

Between cycles the recipe fixes the zero guard and adds `app/retry.py`. A correct follow-up, resumed from the first session, then reports a three-part delta:

- The unfixed config leak stays in the findings with its earlier id.
- The fixed zero guard's id moves to `resolved`, the list of findings that no longer apply.
- The unbounded retry loop in `app/retry.py` arrives as a new finding.